**Why a worker's shell needs four settings on a self-hosted Claude Managed Agents server**

An agent's shell commands go through the `bash` tool of a worker, the process that runs a session's tools. Three variables make that shell execute commands exactly as the agent wrote them:

- An empty `histchars=` keeps the shell from reading `!` as a history reference.
- `INPUTRC` names a file containing `set disable-completion on`. With completion active, the shell would consume each tab character in a command.
- `HISTFILE=/dev/null` prevents the shell from reading or writing a history file.

The three appear in more than one place. If you move workers from Anthropic's hosted service to your own server, start the process that polls for work with all of them set. A custom sandbox image bakes them in and adds a fourth, `TERMINFO`. These Dockerfile lines must come before any `USER` line:

```dockerfile
ENV histchars=
RUN printf '\nset disable-completion on\n' >> /etc/inputrc
ENV INPUTRC=/etc/inputrc TERMINFO=/etc/terminfo HISTFILE=/dev/null
RUN test -r /etc/terminfo/d/dumb
```

`TERMINFO` tells `bash` which directory holds `d/dumb`, the terminal description that it reads. The location depends on the base image:

| Base | Directory |
| --- | --- |
| Alpine with `bash` installed | `/etc/terminfo` |
| Another base, such as Debian or Ubuntu | `/lib/terminfo` or `/usr/share/terminfo`, whichever has `d/dumb` |

The directory occurs twice in the snippet, and both occurrences change together. On an Ubuntu base where the file sits under `/usr/share/terminfo`, the setting becomes `TERMINFO=/usr/share/terminfo` and the last line becomes `RUN test -r /usr/share/terminfo/d/dumb`. That last line halts the build when the file is missing from the directory that it names.